**A verbose job that ended without being asked to**

Farah is debugging a game server. She asked Claude Code to run it in the background with the most detailed logging turned on, then went to lunch. When she came back the server was no longer running, although she had not stopped it or exited Claude Code.

One explanation to check is the output limit on background tasks. When Claude Code runs a Bash command in the background, the output is written to a file that Claude can retrieve with the Read tool. If a task's output exceeds 5GB, Claude Code terminates the task automatically and leaves a note in stderr, the standard error stream, explaining why.

Farah can look for that note. If it is there, lowering her server's log level so that it prints less than 5GB keeps the next run under the limit.